The `search` skill belongs to Anthropic's enterprise-search plugin and is defined in the file enterprise-search/skills/search/SKILL.md of the GitHub repository anthropics/knowledge-work-plugins. It searches every connected MCP source, meaning tools such as chat, email or cloud storage that the user has added in their MCP settings, with a single query. The skill instructs Claude to decompose the user's question, run parallel searches and synthesize the results. Its front matter declares the argument it expects:

```
name: search
argument-hint: "<query>"
```